**We're comparing NetSuite and Infor M3 output in Claude for Manufacturing. Do the quantity signs work the same way in both?**

They do not. The plugin's ERP connector file says Infor M3 writes order, delivery and receipt quantities as positive numbers, and only the material plan signs demand negative. NetSuite, the other ERP the plugin supports, writes sales order and fulfilment lines as negative. The skills are told to record the M3 sign rule for each record type in the *Integrity checks* part of `join-keys.md`. So a delivered quantity read from M3 is positive, and negative demand is expected only from the M3 material plan.